Government ownership alone doesn't remove the registration questions from Anthropic's Verification Portal form opened by a vendor's link. A lab, enterprise, or fund that a government owns or controls must still enter them, as must a separate legal entity. The applicants that may omit registration details, along with the majority owner and finance figure, are public bodies, which supply a government web page naming them. The form requests zero data retention or Enterprise Frontier Safeguards (beta) for Claude use in the vendor's product.